Model fallback is available on self-hosted Claude Managed Agents, where your server can request a fallback model for you. A fallback model is another model that can take over a request after a refusal, which is a decline by a safety classifier. This server-requested option is described for self-hosted deployments of Managed Agents specifically.